Rafael, a project manager at a contract research firm, is planning recruitment and must know whether vacated places can be refilled. One volunteer might leave after group assignment but before the first dose; another might leave after several doses. Example text in Section 7.2 of the NIH/FDA clinical trial protocol template in Anthropic's anthropics/healthcare repository handles the two cases differently. Subjects who sign the informed consent form and are randomized but do not receive the study intervention (the drug, biologic or device being tested) may be replaced. For subjects who sign consent, are randomized, receive the intervention and subsequently withdraw, or are withdrawn or discontinued, the example ends with a choice: "<will> *or* <will not> be replaced." The protocol author picks one. Because this is example text, Rafael's team may use it as written, tailor it or delete it.